**Q: How do I list a PDF's form fields with the pdf skill in anthropics/skills, and what comes out?**

For a PDF that has fillable fields, run this from the directory containing the skill's FORMS.md:

```
python scripts/extract_form_field_info.py <input.pdf> <field_info.json>
```

It writes a JSON file with a list of the fields. Each entry carries a `field_id`, which is a unique ID for that field, and a `page` number that counts from 1. A `type` property says what kind of field it is: "text", "checkbox", "radio_group" or "choice". The general entry format also includes `rect`, the field's bounding box in PDF coordinates.